Whether an agent may use an MCP tool, in Claude Managed Agents on Amazon Bedrock (beta), is governed by the session's IAM role together with the authorization of the gateway that provides the tool. AWS's Web Search Tool falls under the same controls, since it is one of these MCP tools. The AWS service that hands them to agents is Amazon Bedrock AgentCore Gateway.